Picture a custom Agent Skill with `SKILL.md`, a template and three scripts, where only the template has changed. Uploading the template alone would not work as a patch on the Claude API, since files absent from an upload are not inherited from the prior version. All five files have to be sent again. This follows from how Skill versioning is defined: an update means creating a new version, and every version is a complete snapshot of the bundle.